Midway through tuning a board-game rules explainer built on the Claude API, its developer is offered three candidate changes for the next round. None matches his own idea, which is to shorten the examples in the prompt.

He can type it in. The `/claude-api hillclimb` workflow, an iterative improvement loop against a fixed eval, puts decisions such as scope, the next change or another round through the `AskUserQuestion` tool. One call batches up to four related questions, each with two to four concrete options, and the recommendation comes first, labelled "(Recommended)". The tool appends a free-text "Other" option automatically, so the agent does not add its own.

`AskUserQuestion` may be unavailable in headless runs. In that case the workflow falls back to asking one short question at a time.